When a contract designer finishes her work on a fitness-coaching app, someone has to click through settings to take her out of the company's Anthropic organization, and that step often slips for weeks. The operations developer wants it in the offboarding script.

Organization members are an Admin API resource on Claude Platform at `/v1/organizations/users`. In the Python SDK (releases from August 26, 2026 on), `client.beta.organization.users` offers `list`, `update` and `remove`. The script lists members, finds the departing person and calls `remove`.

```python
for user in client.beta.organization.users.list(limit=10):
    print(user)
```

The Python iterator fetches further pages by itself, so `limit` is the page size, not a total. The CLI equivalent is `ant beta:organization:users list|update|remove`, where `--limit` on the member list caps the number of results instead. An Admin API key in `ANTHROPIC_API_KEY` authenticates these calls.